**Treating `setting_name` as a unique key**

*In my Compliance API Security posture response, `setting_name` matches `id` on several controls. Can I index controls by `setting_name` and assume each maps to one setting?*

Don't index by it. `setting_name` is the `name` of the entry in the organization's effective settings that the control reads, and three cases break a one-to-one mapping. It is `null` when the control reads no such entry, as with `oauth_conditional_access`. Two controls can share one `setting_name`, so a map keyed on it would overwrite one of them. Finally, looking the name up in the effective settings can find nothing.

Its purpose is comparing values in code: take the `setting_name`, look it up in the effective settings of the same organization, and handle a miss. To identify a control, use `id`.